Most messages to a knitting-pattern assistant are simple, such as converting a needle size, while a few ask it to resize a whole sweater. The developer already has Claude work harder only on the difficult turns and now wants to drop its reasoning step for extra speed.

The first technique is per-message effort on the Claude API, which varies effort between user turns while keeping the cached prefix. The second is a setting that turns off thinking, or only up-front thinking, which some models accept at some effort levels and others reject.

These two may not combine. The developer checks the current per-message effort restrictions for the chosen model before designing around both. If they can't be used together, the eval helps pick one, bearing in mind that either thinking-off setting can cost quality.